No Anthropic SDK appears anywhere in the Gemfile of a ski-rental kiosk backend: it builds its requests to the Claude API by hand over raw HTTP. The Ruby code has its own OpenTelemetry traces, and the maintainer wants the Claude API's spans connected to them without rewriting the HTTP layer.

That works by passing along the trace context, the information that identifies the currently active span. Before the request goes out, the code injects this context into the request headers:

```ruby
tracer.in_span("suggest_ski_length") do
  OpenTelemetry::Trace::Propagation::TraceContext.text_map_propagator.inject(headers)
  # ... make the HTTP request to the Claude API with these headers ...
end
```

`headers` holds the outgoing request's headers, and `tracer` is the kiosk's own tracer. This technique is for raw HTTP or any client other than the Anthropic SDK. Code that does use the Anthropic Ruby SDK simply calls it from inside its own span.